An interactive-fiction game on the JVM shows Claude's narration as it is produced and passes raw JSON values around for game state. Its author found the request classes without trouble, yet the JSON helpers and the streaming type stay unresolved when imported from the same place.

They are kept elsewhere. The Claude API Java SDK places `JsonValue`, `JsonField` and `JsonSchemaLocalValidation` in `com.anthropic.core`. `StreamResponse` is one level deeper, with the full name `com.anthropic.core.http.StreamResponse`:

```java
import com.anthropic.core.JsonValue;
import com.anthropic.core.JsonField;
import com.anthropic.core.JsonSchemaLocalValidation;
import com.anthropic.core.http.StreamResponse;
```

The `http` segment in the last line matters, because a Java wildcard such as `com.anthropic.core.*` covers the three JSON types and leaves the sub-package out. Request and response types such as `MessageCreateParams` and `Message` remain in `com.anthropic.models.messages` for the game's non-beta calls.